**Assume the attacker can edit the link**

An attacker who holds a link may alter it, and a Model Context Protocol (MCP) server's way of working out who the user is has to hold up even then. This applies whether the server checks a browser session cookie or, being unreachable via the web, uses a different mechanism. The 2026-07-28 specification makes resilience to a modified elicitation URL a MUST for every server implementation of URL mode elicitation, the feature that sends users to external URLs for sensitive interactions.